The new Claude experience, which combines chat and Claude Cowork, can be recognized from the message box. If the box no longer shows the "Chat" and "Cowork" options, the user has the new experience. In that case, some steps for working with live artifacts, meaning artifacts made in Cowork before August 19, 2026, may look different on screen.